**Interrupting an agent's sessions and blocking new work**

Suppose an agent in self-hosted Claude Managed Agents has sessions running, and you want them interrupted with nothing new accepted for now. A single request does both, and the operation is called pausing the agent. The refusal of new work lasts until the agent is unpaused. Don't treat it as a complete stop, since certain work may carry on during the pause.